In a spreadsheet for a crop-irrigation controller company, a developer multiplied every token of a coding agent's transcript by one input price and could not match Anthropic's per-attempt costs.

Anthropic prices its internal agentic-coding benchmark the way a customer's organization is metered on Claude Platform, at list prices and with prompt caching, the feature that reuses repeated context. In the agent loop, each request's prior prompt counts as a cache read, and its new tokens count as a 5-minute cache write, taken from the runs' own usage records. Calls to an advisor, a second model that the working model consults, use no cache and are priced from their recorded tokens.

The spreadsheet needs separate lines for cache reads, 5-minute cache writes and uncached advisor calls, each at the list price of the model involved.